**Matching a GitHub hook to a plugin marketplace**

Lucía, a platform engineer, is tidying the webhooks on her team's GitHub repository. One push hook is unfamiliar, and she wants to learn whether it was set up for the organization's plugin marketplace.

The activity feed of Anthropic's Compliance API, `GET /v1/compliance/activities`, records both ends of that hook's life. `marketplace_webhook_provisioned` is logged when an admin provisions a GitHub push webhook for a marketplace, and `marketplace_webhook_deleted` is logged when an admin removes it.

```
GET /v1/compliance/activities?activity_types[]=marketplace_webhook_provisioned&activity_types[]=marketplace_webhook_deleted
```

Both activities name the marketplace in `marketplace_id`. The provisioning activity may also include `github_webhook_id`, the numeric ID that GitHub assigned and its hooks API returned, which Lucía compares with the hook in her repository. That field is optional and can be `null`, and the deletion activity doesn't list it, so she links deletions by `marketplace_id`.